Error code `AADSTS65001` appears during Entra ID sign-in to Claude Desktop on 3P (third-party) with Microsoft Foundry when the tenant disables user consent and consent has not been granted yet. The fix is **Grant admin consent** on the app registration. The consent covers the permission that the app requests as the scope `https://cognitiveservices.azure.com/.default`, which lets the Microsoft Foundry resource accept the token that Entra ID issues. No sign-in flow is exempt: device code, browser and broker all depend on it. In the API picker it is found under **Azure Cognitive Services** as the **Delegated** permission **user_impersonation**.